A developer building an MCP server for her warehouse inventory system counted twelve tools in her code, yet Claude Code seemed to have access to only some of them. She had been commenting out tools one at a time to find the cause. The `/mcp` command gives a faster check. Claude Code 2.1.323 (November 12, 2026) improved `/mcp` to show how many of a server's tools were left out because the API would reject their input schema, and to state why. An input schema is the description of the inputs a tool accepts. On that version she can run the command in a session:

```
/mcp
```

If tools were dropped for this reason, the count and the explanation appear for her server, and she can correct the schemas accordingly.